**Q: `/review-commerce-agent`, Step 1: how does it find the reference and my agent?**

For the reference implementation, this commerce-builder command checks whether `shopping-agent/core/shopping_agent/backend.py` exists. If it does, the current repo is the `anthropics/commerce-agents` reference; otherwise a clone is used. For your agent, it takes the path you gave as the argument, and without one it uses the code that builds the model request.

The command then tells Claude to fill in one line for each row of the agent map (Loop, Rules, Tools and the rest), citing the file and line that shows it. Comparing with the reference waits until Step 3, and the map is presented in chat before the command goes on.